**Is there any Postgres housekeeping right after the rename?**

*I've swapped in my restored self-hosted Claude Managed Agents database. Does the database itself need any maintenance command at this point?*

Run `ANALYZE`, which rebuilds the statistics that PostgreSQL relies on when it plans queries.

For a Kubernetes deployment, connect to `<database>` as `<role>`, the database and role named in your server's connection string, and execute:

```sql
ANALYZE;
```

It may print warnings about system tables, and those are safe to disregard.

With Docker Compose, send the same statement through the `postgres` container:

```bash
docker compose exec -T postgres sh -c 'psql -U "$POSTGRES_USER" -d "$POSTGRES_DB" -c ANALYZE'
```